The recap feature in Claude Code, added in version 2.1.108, provides context when a user returns to a session. It can be configured in `/config`, and it can be invoked by hand with the slash command below.

```
/recap
```

If telemetry is disabled, the 2.1.108 release notes say to force the feature with the `CLAUDE_CODE_ENABLE_AWAY_SUMMARY` environment variable.